A protection applied on one route is avoided if another option opens a route without it. When a check guards one entry path and a second option exposes the same handlers by a path that skips it, the pattern is split enforcement. When a limit holds on the primary path but an option switches on an alternate path free of it, the pattern is limit bypass. Both appear in the Configuration Interaction Audit, stage 3 of the Claude Security plugin's attack-surface-analysis skill.